**My understanding is that the Zoom plugin for Claude classifies a request first and then uses only the skills it needs, not all of them. Correct?**

Yes. The routing reference in the partner-built Zoom plugin, found in the anthropics/knowledge-work-plugins repository, makes these its first two steps. Step one is to classify the query in the `zoom-general` skill, the plugin's triage layer, along three lines: product intent, platform and integration pattern. Step two is to route the query to the minimum set of specialized skills. The specialized skills each cover one area, for example `zoom-oauth` for auth and scopes or `zoom-rtms` for live media and transcripts, and "minimum" means that a query goes only to the ones it calls for.